**Our company routes Claude Code through an LLM gateway. I authenticate with `ANTHROPIC_AUTH_TOKEN`, there's no API key, and some features never appear no matter how often I relaunch. Is the gateway setup related?**

It can be. Claude Code enables some features through feature flags that it fetches from Anthropic. When you authenticate with `ANTHROPIC_AUTH_TOKEN` and no API key, and `ANTHROPIC_BASE_URL` points at a host other than Anthropic's, such as your LLM gateway, Claude Code has no credential to fetch those flags with.

Ordinarily a first session fetches the flags and saves them on the machine, so a missing flag-gated feature shows up on the next start. In your configuration, sessions after the first also start without freshly fetched flags, so relaunching doesn't refresh them.